The morning after IT tightened sign-in rules, a backend developer named Wei finds that Claude Code won't start. He uses Amazon Bedrock, and the colleague beside him, also on Bedrock, has no trouble.

The likely cause is a leftover credential. When managed settings contain `forceLoginMethod` (which restricts the login method) or `forceLoginOrgUUID` (which restricts claude.ai logins to one organization), Claude Code blocks at startup any session authenticated by `ANTHROPIC_API_KEY`, `ANTHROPIC_AUTH_TOKEN`, or `apiKeyHelper`. Either key alone is enough.

Cloud provider sessions are normally unaffected, which explains the colleague. The exception is a session where one of those three credentials is also present, or where an earlier Claude Console login saved an API key. Wei checks his machine for the two variables, an `apiKeyHelper`, and a saved Console key.